# Code review: Claude Code managed settings for computers that need an API key

The change adds `allowedAdminConsoleOrgUUIDs` to the managed settings that we deploy to developers' computers, so that Claude Code follows our Enterprise Admin Console while developers keep `ANTHROPIC_API_KEY`.

```json
{
  "forceLoginOrgUUID": "your-id",
  "allowedAdminConsoleOrgUUIDs": ["parent-id"]
}
```

**Blocking: remove `forceLoginOrgUUID`.** Claude Code disregards `allowedAdminConsoleOrgUUIDs` whenever `forceLoginOrgUUID` is set, so the new line currently does nothing.

**Blocking: wrong ID.** The value is our **Parent organization ID**. With sign-in from Claude Code turned on, go to **Organization settings > Organization and access** and take the **Organization ID**. The array form is correct.

**Blocking: one organization is missing.** We also have a Claude Console organization with server-managed settings. Its ID belongs in the list before developers move to Claude Code 2.1.337 or standard Claude Desktop 19.9903.0, since those versions limit the server-managed settings of organizations left off the list. The same would apply to a claude.ai organization with such settings.

**Fix the description.** It says that the key is out of reach once a developer signs in. Claude Code doesn't use the key while it sends requests to the connection configured in our console, but our hooks and MCP servers continue to receive both `ANTHROPIC_API_KEY` and `ANTHROPIC_AUTH_TOKEN`.

Suggested version, with the placeholders replaced by real IDs:

```json
{
  "allowedAdminConsoleOrgUUIDs": ["your-id", "other-id"]
}
```

The setting itself needs Claude Code 2.1.336 or later on the computers.